When the question is which AI conversations lie behind a commit, a file or a feature, the Diversion plugin for Claude Code hands the investigation to a sub-agent. That sub-agent runs blame on files and goes through the commit log, and for each commit it turns up it retrieves the Claude Code transcripts linked to it. The command that starts this is:

```
/ask
```